Step 0 of the tabular-review skill, in the corporate-legal plugin of Anthropic's claude-for-legal repository, is titled "What and where." It has Claude confirm three things: the documents, the schema of columns and the output. The documents can come from a VDR MCP (Box, Datasite, iManage), a local folder, a Google Drive folder or a list of files. If there are more than 200, Claude is told to warn that the run will take a while and to offer to start with a materiality-filtered subset.